`POST /v1/organizations/plugins` is the create endpoint of the Plugins API for Claude Enterprise organizations. One call creates both an organization-owned plugin and its first version. That first version becomes the served version, meaning the version that members are given. The response is the plugin object. The Enterprise Admin API key that makes the request needs the `write:plugins` scope.